A new semester rollover is one of the example changes described by `/legal-clinic:customize`, a skill in Anthropic's legal-clinic plugin for law school clinics. The skill gives Claude this wording for explaining the effect before the user confirms: "I'll archive the prior semester's active cases, carry forward matters you flag as continuing, and prompt the incoming students through `/ramp`." Here `/ramp` is another of the plugin's commands.